**Q: My team keeps its customer analytics in Adobe. Is there a way to get at that data from inside Claude?**

Yes, if the data is in Adobe Customer Journey Analytics. The Claude marketplace has an Adobe Customer Journey Analytics listing at claude.com/marketplace/plugins/adobe-cja, and it gives access to that data directly in Claude. The listing describes its purpose as "Run reports using your metrics, dimensions, and segments," so the reports draw on the definitions your team already uses. The page carries an "Add to Claude" link for adding the plugin.